`.permission_policy(BetaManagedAgentsPermissionPolicy::auto())`, set on a toolset's default config in the Rust SDK, selects the `auto` policy for a Claude Managed Agents (beta) agent. The name does not promise unattended execution. A tool call under `auto` can pause for the developer's approval, and the loop that streams the session's events has to answer it. When nobody is watching the run, the answer should be a denial.

```rust
let default_config = BetaManagedAgentsAgentToolsetDefaultConfigParams::new()
    .permission_policy(BetaManagedAgentsPermissionPolicy::auto());
```